A real estate agent arranged her Claude sidebar carefully on her laptop and hopes to see the same order on her iPhone between showings.

For people who have the new look (the beta layout for Claude on the web and Claude Desktop, rolling out gradually on Free, Pro, Max, and Ultra plans), the side menu in Claude for iOS on iPhone and iPad may show their pins and sections in the same order. Sections are the groups made under a user's own headings. She needs iOS 26 or later and the latest version of the app, and this menu is rolling out gradually, so it may not appear yet.

Pinned connector apps don't appear in the iOS menu. If she unpins an older project there, she may need to unpin it on the web too.